The last employee in one state has resigned, and Beth, HR director at a small manufacturer, wants that state taken off the list her employment-law assistant tracks.

When she asks through `/employment-legal:customize`, a skill in the employment-legal plugin of Anthropic's anthropics/claude-for-legal repository, she meets one of its guardrails: Claude is told never to delete a section of the practice profile, the plugin's saved settings. If a user wants to "remove" a jurisdiction, Claude is to offer to mark it this way instead:

```
[Not currently staffed — retain rules for re-entry]
```

As the label says, the state's rules are retained in case the company staffs there again. Claude is also to explain the cost of the alternative: setting the jurisdiction to `[Not configured]` will drop state-specific flagging. Beth decides with both outcomes in front of her.